BioRender is a connector listed in the Claude marketplace, where it can be added to Claude. Its listing describes three uses: searching the BioRender library, finding the user's own files, and generating new scientific figures. All three are done directly from Claude, so one connector covers both locating existing material in BioRender and producing a figure that does not exist yet.